**Can I tell my agent what to put in memory? It's a research agent on the Claude API.**

Yes. With the Claude API's memory tool (`memory_20250818`), which lets an agent write notes to persistent storage under `/memories`, a simple system-prompt instruction steers what gets saved. The general template is:

```text
Only write down information relevant to <topic> in your memory system.
```

Replace `<topic>` with the subject your agent works on. For a research agent that reads long documents and compares them, the guidance might be:

```text
Save comparative findings and key figures, not raw document contents.
```

The tool already injects its own system prompt telling the agent to check its memory directory first, which handles the basic mechanics. Your topical instruction adds direction about which information is worth writing down.